**`BetaLocalFilesystemMemoryTool` on an empty store**

`BetaLocalFilesystemMemoryTool`, the local-filesystem implementation of the Claude API memory tool in the Python and TypeScript SDKs, creates the memory root before Claude makes its first call. When Claude then issues `view` on `/memories` with nothing saved yet, the tool returns the directory list header plus one size-and-path line for the empty directory itself. That first `view` of an empty store is not an error.

```text
Here're the files and directories up to 2 levels deep in {path}, excluding hidden items and node_modules:
{size}\t{path}
```